**Worked example: a bug report and a feature ticket at etoro**

Two paths described in Anthropic's case study on etoro show how requests become shipped work at the trading and investing company.

**Path one: a trader finds a bug on etoro Edge.** Edge is etoro's pro-grade desktop platform for active traders. It launched in July 2026 and brings market monitoring, research, trading and portfolio management together. According to etoro, AI wrote all of its code, with engineers overseeing every change. A bug report proceeds like this:

1. The trader reports the bug from inside the platform.
2. A fix is made, and in most cases it lands within a day.
3. When the fix goes live, Edge asks the trader whether it worked.
4. Nearly all traders say yes, according to the case study.

**Path two: a feature is written up as a Jira ticket.** etoro has an AI system for this called AutoBuilder, which carries a Jira ticket through to a shipped feature.

**Overall output.** The case study, which covers etoro's 2026 work with Claude, counted more than 450 features and 6,000 major code changes delivered by etoro since February.

Yoni Assia, etoro's founder and CEO, saw the company's rebuild as a beginning and described its effect as wider than coding speed: "Claude is changing more than how quickly we write code. It is changing how quickly we can learn, build and turn an idea into something real for our users."